**401 `authentication_error` and 403 `user_profile_billing_not_authorized` after a connection ends**

These two Claude API errors can both follow the end of a connection in Claude Platform linked billing (beta). A connection is the record that ties a customer's Claude organization to one of your user profiles. Once it has ended, each request that uses its access token can get either the 401 `authentication_error` or the 403 `user_profile_billing_not_authorized`. No fixed order applies, so neither error can be expected to come first.